`confirm: null` has a specific meaning in the TypeScript SDK's browser toolset (beta), which runs Claude's browser use tool. Normally, enabling the `javascript_exec` or `file_upload` member without a `confirm` approval callable makes the constructor raise a configuration error. Passing `null` avoids that error, but the SDK then refuses every call to any member, including ordinary actions such as `left_click`.

```typescript
// MyBrowser is your driver subclass; backend is what it operates.
// Constructs without the error, then every call is refused
const browser = new MyBrowser(backend, {
  configs: { javascript_exec: { enabled: true } },
  confirm: null
});
```